**Telling interactive MCP clients apart from headless agents**

A server author who wants to know whether a connection comes from an interactive client or a headless agent should not count on the current Model Context Protocol (MCP) roadmap to deliver that capability. As of the 2026-11-16 update, the topic is one of several still being discussed, and it could be taken up once the Agent Identity Working Group takes shape. It has no place on the list of prioritized deliverables. The name used for the concept is human-presence attestation.